**Q: Is there some way to run a validity check on a plugin marketplace from Python? One of ours is an archive and another is a repository.**

Yes, the Anthropic Python SDK has a beta method for each case on `client.beta.organization.plugin_marketplaces`. For the archive, call `validate_archive(**params)`, which sends POST /v1/organizations/plugin_marketplaces/validate_archive. For the repository, call `validate_repository(**params)`, which sends POST /v1/organizations/plugin_marketplaces/validate_repository. Either way the result is a `BetaPluginMarketplaceValidationReport`, so both checks hand back the same type. Neither path contains a marketplace ID.

```python
marketplaces = client.beta.organization.plugin_marketplaces
archive_report = marketplaces.validate_archive(**archive_params)
repo_report = marketplaces.validate_repository(**repository_params)
```